Greta, a careful backend developer, wants to read each script Claude writes before it runs. In Claude Code's experimental Code Mode, the `REPL` tool runs that JavaScript, so she saves an `ask` rule in `~/.claude/settings.json`:

```json
{
  "permissions": {
    "ask": ["REPL"]
  }
}
```

In a new session, the prompt appears without the code. Greta presses `Ctrl+O`, expands the **Code** row, reads it, and presses `Ctrl+O` again to return and answer. From the main conversation, a subagent's code isn't shown in that view.

Her yes carries weight in auto mode. Once she approves, the code starts even when auto mode's classifier would have blocked it, and its project edits and read-only commands run with no further prompt.